**Briefing: Results Mutiny Reported After Adopting Claude Opus**

**Company.** Mutiny is a software startup based in North America. It helps go-to-market (GTM) teams make the customer-facing assets used to generate pipeline and close deals, including personalized pitch decks, deal rooms and business cases. Reps do not wait for marketing or design. They describe the asset, and Mutiny's AI agents, built on the Claude Platform, produce it in the customer's brand.

**The change.** Mutiny made Claude Opus its default model in late January 2026. Jaleh Rezaei, CEO and Co-founder, regarded the upgrade as an inflection point. "Once we put in Opus, the product worked," she said. "It enabled us to have a public launch."

**Reported figures.** All of the numbers below appear in Anthropic's Mutiny case study, and they come from different kinds of measurement.

| Result | Basis |
|---|---|
| 3x improvement in design satisfaction | In-app asset quality ratings from users, measured since Claude Opus became the default |
| 4.5x faster creation of sales assets than previous workflows | What users said in early customer surveys |
| 9 out of 10 sales reps said Mutiny gave them an edge in competitive deals | Early customer surveys |
| Every respondent rated design quality as meeting or exceeding their own designers' bar | Early customer surveys |
| 120% week-over-week growth in monthly recurring revenue (MRR) | The period since Mutiny's launch |

**Reading the table.** The satisfaction figure was measured by Mutiny inside its product. The speed, competitive-edge and design-quality figures are what customers reported in early surveys. The revenue figure is a weekly growth rate counted from launch, and the case study presents it as business traction that followed from product quality.